A data analyst at a market-research firm works only in Python and wants a script that reacts when Zoom reports that a focus group's media stream has begun. The RTMS SDK quickstart in the partner-built Zoom plugin (anthropics/knowledge-work-plugins) includes a Python version of the Zoom RTMS SDK, which receives meeting media. She imports it as `import rtms`, and the example loads environment variables with `load_dotenv()`. A function decorated with `@rtms.onWebhookEvent` receives each webhook as a dict, from which she reads `event` and `payload`. Calling `rtms.run()` starts the webhook server's main loop.

```python
import rtms
from dotenv import load_dotenv

load_dotenv()

RTMS_EVENTS = ['meeting.rtms_started', 'webinar.rtms_started', 'session.rtms_started']

@rtms.onWebhookEvent
def handle_webhook(webhook):
    event = webhook.get('event')
    payload = webhook.get('payload', {})

    if event not in RTMS_EVENTS:
        return

    client = rtms.Client()
    client.join(payload)

if __name__ == '__main__':
    print('Webhook server running...')
    rtms.run()
```